**Q: HubSpot Sales plugin for Claude: how do calls get logged? Any way to spot stuck deals?**

You log a call by describing what happened. The HubSpot Sales plugin for Claude uses that description to log the call and update your HubSpot records, a workflow that its marketplace listing names call logging. For stuck deals, the plugin lets you review your pipeline to surface the ones that are stalling, which the listing names pipeline overview. Both workflows run directly from Claude and are among the skills that the plugin adds to cover the full sales day.